**The `source` field of a Skill object**

`source` is the field of a Claude API Skill object that says where the Skill comes from. It is an object with a `type` that takes one of four values. `"custom"` means the platform user authored the Skill, and it is private to their workspace. `"anthropic"` means Anthropic published it, and it is shared and read-only. `"anthropic_example"` marks a sample Skill published by Anthropic. `"plugin"` marks a Skill resolved from an installed plugin.

```json
"source": {
  "type": "custom"
}
```